**Self-Test: Can the Claude Tool Runner Do This?**

The tool runner is a beta feature of the Python, TypeScript, Java, Go, Ruby, PHP and C# SDKs that runs the tool-use loop for a Messages API agent. Answer each question before reading on.

**1. Your PHP agent needs the tools of an MCP server. Should you write code that wraps each MCP tool for the runner?**
No. All seven SDKs with a runner convert an MCP server's tools into runner tools, so a hand-written bridge duplicates what the SDK provides.

**2. A video-rendering tool takes a long time, and you want to reply to the call at once with `status: "running"`. Does the runner handle it?**
It does not. A slow call answered right away in this manner is an async tool, which the runner doesn't support. Write the loop yourself for that agent.

**3. A tool returns a long product catalog that you want to cache. Must you leave the runner to mark it?**
No. You can mutate a tool result before the runner sends it back to Claude. Adding `cache_control` for prompt caching is one use, and reshaping the tool's output is another.

**4. A chat interface has to show output as it is generated. Is streaming a reason for a manual loop?**
Streaming is supported by the runner, so it is not.

**5. The same chat runs for a long time. How do you enable server-side compaction?**
Use the beta `compact-2026-01-12` and include a `compact_20260112` edit in `context_management`. Do not confuse this with on-demand compaction through `compact_before_next_turn()` or `compactBeforeNextTurn()`, which needs the beta `compact-2026-09-04` instead.